An analytics engineer at a robotics company wants usage broken down by team: activity, chats and sessions for everyone in a Claude Enterprise group. She started matching records by email, and sessions run by agents aren't landing under any person.

The Compliance API provides a shared key. Each record from `GET /v1/compliance/groups/{group_id}/members` has a `user_id`, the same `user_...` identifier accepted by the Activity Feed's `actor_ids[]` filter and by the `user_ids[]` filters on the chat list and remote session list.

Session objects can be joined on it too. The value matches `user.id` on local sessions and on user-owned remote sessions. Since the local session list offers no user filter, she attributes those sessions by that field. Agent-owned remote sessions differ: a human's ID appears in `started_by_user.id`, and only when one is recorded, so her join must tolerate its absence.